**Q: Our tokens don't have a `groups` field. How do I tell the Claude apps gateway where membership lives?**

Set `groups_claim` in the `oidc` block of `gateway.yaml`. It names the claim in the id_token (the identity token from your identity provider) that carries group membership, and it defaults to `groups`. Microsoft Entra, for example, emits app roles under `roles`, which a flat key handles:

```yaml
oidc:
  groups_claim: roles
```

When the claim is nested inside other objects, give the Claude apps gateway an RFC 6901 JSON Pointer, a slash-separated path into the token, in the same field:

```yaml
oidc:
  groups_claim: /resource_access/gateway/roles
```